**A mod returns a setting of the wrong type or range**

If a Claude Code mod's `settings.read` hook answers with a value outside a key's schema, such as the wrong type or an out-of-range number, Claude Code rejects the answer for that one key only. The key stays at the value that the settings sources merged to before hooks responded. The hook at fault may be yours or another mod's. In the debug log, the event is recorded as:

```text
settings.read: the answer for <key> is no value the key can hold; the settings' own value stands
```